A theater company's general manager has run her touring plan past a fresh Claude conversation, question by question. She now wants a broader critique of the whole plan, beyond the individual answers.

The manual form of Reader Testing in Anthropic's doc-coauthoring skill (anthropics/skills on GitHub), used when sub-agents are not available, supplies three additional check questions for Reader Claude, the fresh instance that has no context from the drafting:

- "What in this doc might be ambiguous or unclear to readers?"
- "What knowledge or context does this doc assume readers already have?"
- "Are there any internal contradictions or inconsistencies?"

The manager asks them in the fresh conversation. Back in the authoring conversation, the skill has Claude ask her what Reader Claude got wrong or struggled with, state its intention to fix those gaps, and loop back to refinement for any problematic sections.